**Q: Are the OAuth app and its service account the same identity in Claude Platform OAuth? I keep conflating them.**

They're different things in your Claude organization, your company's organization account with Anthropic. The OAuth app is a registration that identifies your product to `auth.claude.com`. It has a client ID, a name, a logo, a homepage, and redirect URIs. A service account is a non-human account in the organization, and your app's operator service account is the one your back end authenticates as when it bills a customer. The registration says which product is making a request, while the operator service account is the account behind billing. Claude Platform OAuth is a Beta Service and might not be suitable for production use.